**How does Anthropic's ticket routing prompt open? I never know what to write above the ticket text when prompting Claude.**

It starts by assigning a role: "You will be acting as a customer support ticket classification system." The same paragraph states the job, which is to analyze support requests and output an intent label plus a one-sentence summary for each.

Once the ticket has been inserted, the prompt tells Claude what to look for:

```
Please carefully analyze the above request to determine the customer's core intent and needs. Consider what the customer is asking for or has concerns about.
```

Claude therefore gets a clearly defined role and a focus: what the customer fundamentally wants, including both explicit requests and worries. Format instructions, the valid labels, and examples come after that.